Hannah is an IT administrator whose company is opening a new office. She wants one Python script that updates the list of permitted network addresses, works through employees' requests for connectors, and handles the repositories and plugins attached to the company's Claude Tag Bundles.

The Anthropic Python SDK covered all three areas in version 2.19.0 (2026-12-09). That release added Connectors, Connector Requests and Connector Request Blocks to the Admin API. It added support for reading and replacing the IP allowlist, and it added endpoints for Claude Tag Bundle repositories and plugins.

Since the allowlist operations are read and replace, Hannah's script reads the current IP allowlist, adds the new office's addresses to what it read, and submits the result as the replacement. She installs 2.19.0 or later before writing it.